By default, a GitHub repository attached to a Claude Managed Agents deployment appears in the container at `/workspace/<repo-name>`. A different directory is selected with `mount_path`, and the repository itself is identified by its GitHub address in `url`. The Anthropic Terraform provider places these two optional strings in `resources.github_repository`, within its `anthropic_beta_deployment` resource. This fragment gives only the address and keeps the default location.

```terraform
github_repository = {
  url = "https://github.com/<owner>/<repo-name>"
}
```